# Comparing Three Skills in Month End Closer: roll-forward, audit-xls and xlsx-author

The Month End Closer plugin for Claude bundles `month-end-closer`, which runs the close, with five skills: `accrual-schedule`, `audit-xls`, `roll-forward`, `variance-commentary` and `xlsx-author`. Three of those skills are compared here, because one builds a schedule, one checks a spreadsheet and one writes a spreadsheet file.

| Skill | Job | Scope or setting |
|---|---|---|
| `roll-forward` | Builds a roll-forward schedule | A balance-sheet account, for month-end close packages |
| `audit-xls` | Audits a spreadsheet | A selected range, a single sheet or the entire model |
| `xlsx-author` | Produces a .xlsx file on disk | Managed-agent sessions with no open Office app |

**Building.** A roll-forward schedule shows how an account moved from its opening figure to its closing figure. In `roll-forward`, the beginning balance plus activity less reversals equals the ending balance, and every one of those components is tied to the general ledger (GL).

**Checking.** Formula accuracy, errors and common mistakes are what `audit-xls` looks for. Its scope is adjustable: it can be as narrow as a selected range, cover one sheet, or extend to the whole model, including financial-model integrity checks such as whether the balance sheet balances.

**Writing a file.** The `xlsx-author` skill works headless, which means that it creates the .xlsx file on disk instead of driving a live Excel workbook. That mode suits a managed-agent session in which no Office application is open.